A green build hid a useless test at a subtitle-translation company. Its pipeline step treated exit code 1 as a harmless warning for both scripts that guard preserved thinking on Claude Opus 5.5, the Claude API check that invalidates thinking blocks after earlier turns are edited.

In CI, any non-zero exit from these scripts is the signal. The codes are:

- `drop_block_probe.py`, which replays captured conversations: 0 for no break, 1 when a conversation was inconclusive, 2 when at least one conversation broke
- `prefix_diff.py`, which compares consecutive requests: 1 on any mismatch or chain break

The probe's codes are not ordered by severity, so 1 should not be read as a milder 2. For the diff script, 1 is the code that reports a real problem. The pipeline step should fail on anything other than 0.